**Which tools come with CAISey in Claude?**

Four tools are named on the CAISey listing in Anthropic's Claude marketplace:

- `ask_caisey`
- `get_caisey_session`
- `list_caisey_sessions`
- `render_citation_page`

The listing gives these by name only. CAISey is described there as an AI-assisted research and information tool embedded directly into the CAIS platform, and it gives CAIS platform users access to alternative investment products data made available on the platform. Its intended users are financial advisors on CAIS who are evaluating and comparing those products.